Having Claude produce a JSON body with a status string, a data payload, an optional error list and metadata takes two steps in Python. First, declare those four fields on a Pydantic `BaseModel`. Second, give the class to `client.messages.parse()` through `output_format`, which is how the Anthropic Python SDK applies structured outputs (responses that follow a schema). Here the class is named `APIResponse`.

```python
from pydantic import BaseModel


class Payload(BaseModel):
    message: str


class APIError(BaseModel):
    code: str
    detail: str


class Metadata(BaseModel):
    request_id: str


class APIResponse(BaseModel):
    status: str
    data: Payload
    errors: list[APIError] | None = None
    metadata: Metadata


client = Anthropic()
response = client.messages.parse(
    model="claude-opus-5-6",
    max_tokens=1024,
    output_format=APIResponse,
    messages=[{"role": "user", "content": "Write an API response for an invalid email."}],
)
print(response.parsed_output)
```